The bill fell sharply, yet the stopwatch shows the same seconds as before: what does that say about a Claude API workload with a short prompt? There was little reprocessing time to remove, so any gain in time to first token is lost below what can be measured. This outcome is possible with prompt caching. In such a workload it should not be counted as a latency improvement, and the decision to retain it rests on cost alone.